**Launch day notes for an app and three connectors**

A small team keeps these notes while taking its Signing in with Claude OAuth app (beta) public. Three listed connectors should offer **Continue with Claude**, the dialog box that lets people sign up while adding a connector.

**Morning.** We tested connectors A and B on their test pages. The app was limited to our organization and not yet approved by Anthropic, so opening it to other people would cut off members who aren't test users. We added eight colleagues as test users in the same save, within the limit of 10. Until approval, only test users can sign in. With an approved app, anyone could have signed in after a few minutes.

**Midday.** While publishing, we found **Include your connectors** and selected A and B before submitting. Both servers use this app's client ID, which is required, and the maximum is 10 connectors. The Console submitted them right after the app.

**Afternoon.** Connector C passed its test, but the app was already in review. **Submit for review** was available under **Connectors** on the **Settings** tab, which isn't guaranteed. We switched to the default workspace and added C to the same review. This stands in only for the selection at publish time; the other steps still apply to C.

**Still open.** Show the Claude sign-in button to everyone as soon as the app's status is **Active**. Then check A, B, and C one by one, because approval of the app doesn't mean approval of a connector.